Suppose a Java service has to act on each person in an Anthropic organization, however many pages the member list spans. The Claude Admin API, which handles organization management, supplies the list, and the Java SDK (releases from August 26, 2026 on) can fetch successive pages for the service. The listing call is `client.beta().organization().users().list(params)`, with `params` as the builder-made list parameters, and appending `.autoPager()` makes the loop page automatically.

```java
for (var user : client.beta().organization().users().list(params).autoPager()) {
    System.out.println(user);
}
```